**`@claude review always` on a draft**

The Claude Code Review command `@claude review always` starts a review and subscribes a GitHub pull request to push-triggered reviews, meaning that later pushes start reviews. On a draft pull request, the subscription part is delayed: it takes effect once the pull request is marked ready for review.

```text
@claude review always
```

Until then, further reviews of the draft have to be requested by comment.